"CSP Blocks SDK" is an entry in the virtual-agent web troubleshooting guide of the Zoom plugin, a partner-built plugin for Claude. CSP stands for Content Security Policy. According to the guide, the fix is to add CSP directives for the script, connect, media, font and image paths that the Zoom SDK requires. After that change, the guide says to re-test with the browser console open and to look there for wasm (WebAssembly) or websocket policy errors.